The words "user" and "customer" can refer to several kinds of entity in one company, such as a user, an account or an organization, related 1:1, 1:many or many:many and joined by particular ID fields. Sorting out those types, relationships and linking fields is called entity disambiguation, and the data-context-extractor skill in Anthropic's anthropics/knowledge-work-plugins repository marks it as critical among the core questions Claude asks analysts.